A QA tester clicks Allow on two waiting commands in quick succession in a homemade Claude Managed Agents client, and the second click fails with this error:

```
400 no non-archived thread is waiting on tool_use_id
```

The client sent each approval separately, and a second racing send can be rejected this way. When several tools block a session at once, their `user.tool_confirmation` events belong together in one `events.send` call. The controller in the assistant-ui quickstart (anthropics/claude-quickstarts) debounces clicks into a batch for exactly this reason.

If the 400 does occur, the quickstart's setup guide gives the recovery. Refetch the latest `requires_action`, the stop reason whose `event_ids` list names the tool calls the session is waiting on, and answer only the ids that are still listed there.